Metrics on Zoom meetings, webinars, Zoom Rooms, chat, meeting quality, CRC port usage, client feedback and client versions are all retrieved from paths beginning with `/metrics`. There are 26 such operations, and none uses a method other than `GET`. The partner-built Zoom plugin for Claude, in its `references/accounts.md` inventory of the Zoom Accounts API, groups them under the Dashboards tag.